**How an MCP task carries its result, error or pending requests inline**

A client checking on an asynchronous request gets the status and its payload in one object. A finished task includes `result`, a task stopped by a JSON-RPC error includes `error`, and a task waiting on the client includes `inputRequests`. Working and cancelled tasks bring no extra payload. These five shapes are `CompletedTask`, `FailedTask`, `InputRequiredTask`, `WorkingTask` and `CancelledTask`, and their union is named `DetailedTask`. In the Model Context Protocol (MCP) Tasks Extension proposal SEP-2663 (created 2026-04-27, Final, not updated for later protocol changes), it appears in both `tasks/get` responses and `notifications/tasks` notifications.